A hotel group's developer wants a rejected upload to open a ticket assigned to the right team, noting who tried it and in which app. His first idea is to make staff put their names in file names.

That isn't needed. With file checks (beta, Claude Enterprise), an Inference hooks feature, Anthropic sends the organization's AI security server a file frame for a covered claude.ai upload. Alongside the file's metadata and sensitivity labels, the frame holds the member's ID, email address and group names, the app that the member used, and the conversation ID.

Several of these can be missing. The ID, email address and group names are each present when available, and the conversation ID appears only if the app sends one. The ticket code should route by group name when one arrives and fall back to a general queue when none does.